**Which way of handing the SDK a customer token survives a stray API key?**

*New to Claude Platform OAuth. I can either export the token or give it to the client in code. Any difference?*

Yes, once `ANTHROPIC_API_KEY` is present in the process. Give the customer's OAuth access token to the Anthropic SDK client as its authentication token when you build the client, and that client sends only the token, even with the key set. A client that picks the token up from `ANTHROPIC_AUTH_TOKEN` behaves differently: it sends the API key in place of the token, and the request is then not limited to that customer.

The token in question is the per-customer credential from Linked billing (beta), which can bill only the customer it belongs to.